Keeping the old default egress behavior on Kubernetes takes explicit configuration once self-hosted Claude Managed Agents moves past release 0.14.0. Choose `publicInternet`, and supply `egress.clusterCIDRs` and `egress.cmaServer` alongside it. Whichever mode you pick, `helm upgrade` needs the choice written in each sandbox values file, such as `cma-values.yaml`. The setting that holds it is `egress.mode`.